Computer use is available on Claude Models on Google Cloud (Anthropic managed), with a limit on tool versions. Four models reject `computer_20251124` there: Claude Fable 5.2, Claude Mythos 5.2, Claude Opus 5.6 and Claude Sonnet 5.6. Use `computer_toolset_20260801` with them. Beyond those rejections, which versions the platform accepts is unconfirmed. For Claude Fable 5.2 and Claude Mythos 5.2 the rejection is not specific to this platform; it applies everywhere but Amazon Bedrock.